**Mail.Read.Shared and the Outlook read permissions of Claude's Microsoft 365 connector**

Mail.Read.Shared is the delegated permission that lets Claude's Microsoft 365 connector search shared mailboxes a user has delegate access to, through either full access or folder-level delegation. It needs only standard admin consent and the delegate permissions already configured in Microsoft 365. The connector's Outlook read permissions for work and school accounts also include MailboxFolder.Read for the mailbox folder structure, MailboxItem.Read for items in the mailbox, and MailboxSettings.Read for settings such as the user's timezone. Delegated means that Claude acts on behalf of each individual user.